**Granted both rate limit increase actions against our `wrkspc_...` ARN. No effect. Why?**

The resource is the problem. `ListAccountRateLimitIncreaseRequests` and `CreateAccountRateLimitIncreaseRequest` on Claude Platform on AWS are account-scoped, and a statement whose `Resource` is a workspace ARN doesn't grant them. Switch to a wildcard:

```json
{
  "Effect": "Allow",
  "Action": [
    "aws-external-anthropic:ListAccountRateLimitIncreaseRequests",
    "aws-external-anthropic:CreateAccountRateLimitIncreaseRequest"
  ],
  "Resource": "*"
}
```

Neither action has a public API route, so you won't find an endpoint to test them against. They control **Request higher limits** on the **Rate limits** page of the Claude Console: the first authorizes seeing the button and the second authorizes sending a request. The button also needs the Admin role.